**Worked example: matching two requests to Cucumber Studio MCP tools**

Suppose a tester has added Cucumber Studio MCP, a Model Context Protocol (MCP) server, to Claude. The server lets AI assistants pull project information, test scenarios, test runs and action words out of Cucumber Studio. Its marketplace listing claims four features (project management, scenario browsing, reusable test steps access and test execution monitoring) along with comprehensive error handling and type safety. The two requests below are matched to tools by name.

**Request one: "Show me the action words that carry a certain tag."** The server has three tools for action words:

```
cucumberstudio_list_action_words
cucumberstudio_get_action_word
cucumberstudio_find_action_words_by_tags
```

Because the request mentions a tag, the third name is the match. A request for the action words in general would point to the list tool, and a request about a single action word would point to the get tool.

**Request two: "How are our test runs going?"** This falls under test execution monitoring, where six tools are available:

```
cucumberstudio_list_test_runs
cucumberstudio_get_test_run
cucumberstudio_get_test_executions
cucumberstudio_list_builds
cucumberstudio_get_build
cucumberstudio_list_execution_environments
```

The first two names cover test runs, one for listing and one for getting a run, and `cucumberstudio_get_test_executions` is named for the executions. If the tester follows up with a question about builds, `cucumberstudio_list_builds` and `cucumberstudio_get_build` are the names that fit. A question about where tests execute matches `cucumberstudio_list_execution_environments`, the only tool in Cucumber Studio MCP named for execution environments. None of these six has a find-by-tags form like the one that action words have.